Canopy, as described in `prompts/canopy/BUILD_PLAN.md` in Anthropic's archived `riv2025-long-horizon-coding-agent-demo` repository, is a project management application that the demo's coding agent is told to build. It covers issues, sprints, Kanban boards, epics, dashboards and filtering. Users create projects, manage backlogs, plan sprints and follow progress through dashboards and reports. The plan asks that the interface feel professional and polished, with "a distinctive forest-inspired color palette that avoids typical AI-generated aesthetics."